The endpoint `https://api.anthropic.com/v1/models/claude-opus-4-8` returns Claude Models API metadata for Claude Opus 4.8 over raw HTTP, with the model ID as the last part of the path. The request sends two headers: `x-api-key` with the API key and `anthropic-version` set to `2026-10-21`. The JSON response contains `id`, `display_name`, `max_input_tokens`, `max_tokens` and `capabilities`.

```bash
curl https://api.anthropic.com/v1/models/claude-opus-4-8 \
  -H "x-api-key: $ANTHROPIC_API_KEY" \
  -H "anthropic-version: 2026-10-21"
```